**Q: I assumed the QuickNode plugin for Claude only handles a handful of big chains and just shows data. Am I wrong?**

You are mistaken on both points. According to its Claude marketplace listing, the QuickNode connector lets users manage endpoints across 80+ chains and 135+ networks. It also does more than display information. The listing names four kinds of work: managing endpoints, monitoring logs and usage, configuring rate limits and security controls, and handling billing visibility. All of it is described as done from natural language, meaning you describe what you want in ordinary words in Claude. Configuring rate limits and security controls changes settings, so the connector is not limited to viewing.